**Q: Midterm in two weeks. Does Studytote's Claude plugin make revision plans from my own notes, or only generic ones?**

It works from your own material. The exam-prep skill in the Studytote plugin for Claude builds an exam revision plan and practice questions from the student's own syllabus, lecture notes and weak topics. So the plan draws on what your course covers and on the areas where you are weakest. The skill is meant for when a student mentions an upcoming exam, midterm, final or quiz, which means your midterm is the kind of occasion it was written for. It is one of five study-coaching skills that the plugin adds.